Before a product launch, a lead-gen (lead generation) push or an awareness campaign, a team may want a full brief that states the objectives, the audience and the messaging. It may also want the channel strategy, content calendar and success metrics in that document. In Claude's Marketing plugin, the command that generates this brief is `/campaign-plan`.